Knowing whether each criterion favors lower or higher values, and whether each option satisfies the hard requirements, takes information that a list of design variants and measured properties does not supply. In the claude-for-manufacturing plugin, the variant manifest contract therefore places both per-criterion direction and constraint compliance outside the manifest. They arrive separately, together with the trade study matrix of criteria, weights and scores, and the skill responsible for loading them is `trade-study-report`, the manifest's consumer.